**Q: I just installed the employment-legal plugin from Anthropic's claude-for-legal repo. My manager wants to bring on a contractor. How do I ask it about that, and do I need all the details written up first?**

A write-up is optional. The worker-classification skill is invoked with a slash command, and a description of the proposed arrangement can follow it:

```
/employment-legal:worker-classification
We want to bring on a data scientist for 6 months, working out of our
SF office, using our tools, embedded in our analytics team.
```

Running `/employment-legal:worker-classification` with no description also works, and the skill then asks for details. Your situation matches its intended use: it is meant for requests such as "we want to bring on a contractor", "is this a vendor or a temp" or "how should we classify this person".